Code that relies on a technically public internal of the Anthropic Go SDK, one neither intended nor documented for external use, may break after a minor version upgrade. The same can happen with a change judged unlikely to impact the vast majority of users in practice. These two kinds of backward-incompatible change are the reason this Claude API library is said to follow SemVer (semantic versioning) conventions generally, rather than in every case.